**`ToolResultBlockParamStatusRunning` in the Claude Go SDK**

`anthropic.ToolResultBlockParamStatusRunning` is the Go constant that marks a tool call as still in progress under async tools on the Messages API. It is assigned to the `Status` field of an `anthropic.ToolResultBlockParam`. Two companions complete the setup: `anthropic.WaitTool20261101Param`, which declares the required wait tool in `tools`, and `option.WithMaxRetries(10)`, which builds a client with 10 retries.

```go
client := anthropic.NewClient(option.WithMaxRetries(10))

// entry in tools:
{OfWaitTool20261101: &anthropic.WaitTool20261101Param{MaxWaitSeconds: anthropic.Int(600)}}

// field of anthropic.ToolResultBlockParam:
Status: anthropic.ToolResultBlockParamStatusRunning
```